**Inputs to `/vendor-review`**

`/vendor-review`, the vendor evaluation skill in the Operations plugin of Anthropic's anthropics/knowledge-work-plugins repository, asks the user for three things. It needs the vendor name, so it knows who is being evaluated. It needs the context, meaning whether this is a new vendor evaluation, a renewal decision or a comparison. It also needs details, which can be contract terms, pricing, a proposal document or current performance data.